To learn what GitHub repository access a newly created Claude Code agent proxy profile grants, read its creation record in the Compliance API, the `ccr_agent_proxy_profile_created` activity. A profile is a reusable bundle of access policy, and its GitHub grants are reported per GitHub App installation: every installation gets its own entry, labeled with `github_installation_id`. No entries at all means that the profile grants no GitHub access. The optional array holding these entries is `github_access`.